Something looks off in the admin panel of a landscaping estimator. After an agent drafts a quote for one garden, the "results" tab fills with plant catalogs, old soil reports and sample photos that the developer uploaded weeks earlier for other jobs.

The tab is calling the Files API List operation on Claude Platform with no filter. A plain `GET /v1/files` is not tied to any Claude Managed Agents session; it returns all files uploaded to the account. That makes it suitable for an account-wide inventory and wrong for showing what one run produced.

The remedy is the `scope_id` filter, which limits the list to the files that a given session wrote to `/mnt/session/outputs/`. In TypeScript SDK syntax, with the Managed Agents beta included:

```ts
client.beta.files.list({ scope_id, betas: ["managed-agents-2026-04-01"] })
```

The HTTP form of the filtered request is `GET /v1/files?scope_id=...`.